String matching on an omission notice can break, because the phrasing of that notice is subject to change. This matters for applications using Claude's beta MCP connector in the Messages API, where an image from a Model Context Protocol (MCP) tool is sometimes left out. Such an omission doesn't halt the response. Both sides, the application and Claude, get the same substitute for the picture: a `text` block saying that an image was left out.